**How long will a Managed Agents client keep trying during an outage?**

Indefinitely, if it follows the Python reference tool loop for Claude Managed Agents (beta; Python 3.11+, `anthropic` 2.19.0+). As long as failures come back as 5xx, 408, 409 or 429, or as an `APIError` with no `status_code` (treated as 500), nothing limits the loop's attempts. The wait is 10 seconds before resending an event and 1 second before reopening the stream. Beneath that unlimited layer, the SDK performs its own retries, configured when the client is built:

```python
sessions = AsyncAnthropic(max_retries=10).beta.sessions
```